At a publishing house on Claude Enterprise, the person who created the key for editing permitted networks moved to another role in spring. A developer building a read-only audit report finds the old key still active and wants to reuse it.

That behavior is expected. An Enterprise Admin API key with the `write:ip_allowlist` scope keeps working after its creator changes role or leaves. The scope lets it read and replace the organization's IP allowlist through the Admin API, a beta that uses the header `admin-ip-allowlist-2026-10-22`. Such a key belongs in a secrets manager, and it should be deleted once it is no longer used.

The audit report shouldn't hold it at all. Tools that only read the list should get `read:ip_allowlist`. The primary owner creates that key in claude.ai, in the organization whose list the report reads.